On a Tuesday evening, Amara notices a rash on her forearm. She manages a garden centre and would like to have it looked at before the weekend rush, so her question is how soon a visit booked online tends to happen. Zocdoc's listing in the Claude marketplace offers one figure: "One in three appointments take place within 48 hours of booking." This is Zocdoc's claim, and it describes a share of appointments, one third, so it does not promise any particular patient a visit within two days. What Amara can check directly is availability. Using the Zocdoc plugin in Claude, she shares what she is looking for, sees open appointments with in-network doctors who accept new patients, and can book one instantly without leaving the chat.